**Fields of the forecast model in the MCP weather tutorial**

*Python MCP weather server tutorial: what's in a forecast result?*

The `get_forecast` tool's structured data follows the Pydantic model `Forecast`, which holds `latitude`, `longitude` and a list of `Period` objects, soonest first. The tutorial targets the Model Context Protocol's Python SDK, version 2.4.0 or higher. Every field carries a `Field(description=...)`, and `temperature` is an integer whose unit (F or C) sits in a separate field:

```python
class Period(BaseModel):
    """One period of a forecast."""

    name: str = Field(description="Label for the period, e.g. Tonight or Tuesday")
    temperature: int = Field(description="Forecast temperature")
    temperature_unit: str = Field(description="Unit of the temperature, F or C")
    wind_speed: str = Field(description="Wind speed, e.g. 10 to 15 mph")
    wind_direction: str = Field(description="Wind direction as a compass point")
    detailed_forecast: str = Field(description="Prose description of the period")


class Forecast(BaseModel):
    """The forecast for a location."""

    latitude: float = Field(description="Latitude the forecast is for")
    longitude: float = Field(description="Longitude the forecast is for")
    periods: list[Period] = Field(description="The forecast periods, soonest first")
```